Someone using Claude for iOS who wants a paid upgrade can subscribe from inside the app. Payment goes through as an in-app purchase, reached by way of the side menu and the Settings screen. The plan offered along this route is Claude Pro, which the iOS app labels on its selection button as "Get Pro plan."